Ask Aya, the AI support tool that the National Domestic Workers Alliance (NDWA) built on Claude, had a stated growth target when NDWA leaders took part in a Q&A with Anthropic. Chief Strategy and Impact Officer Alistair Stephenson said: "Our immediate focus is growing toward our goal of bringing 10% of the 2.2 million domestic workers in the U.S. into Ask Aya in the next 36 months." The figure was a goal at the time he spoke, not a result.